A retailer tags product photos' captions with Claude Haiku 4.5 and is shifting the job from the Claude API to Amazon Bedrock's `bedrock-runtime` endpoint. The developer plans to put `anthropic.` in front of `claude-haiku-4-5-20251001` and call it done.

The start of the string would be right but the ending incomplete. On `bedrock-runtime`, models from before the Claude 4.6 generation keep their snapshot date and also end in `-v1:0`:

```text
anthropic.claude-{name}-{major}-{minor}-{YYYYMMDD}-v1:0
```

For Claude Haiku 4.5, that gives `anthropic.claude-haiku-4-5-20251001-v1:0`.

One more piece is needed to call the model. The developer adds an inference profile prefix, such as `global.` or `us.`, to the front of that ID. This dated format is specific to `bedrock-runtime`; Amazon Bedrock's `bedrock-mantle` lists these earlier models by an ID without the date.